**Why would data retention block Claude Opus 5.6 when it never came up for us on Claude Opus 4.8?**

Claude Opus 5.6 is a Covered Model, and Claude Opus 4.8 isn't. The same goes for the other models that you'd migrate from: Claude Opus 5.5, 5, 4.7, 4.6, 4.5 and 4.1, and Claude Sonnet 5, 5.5 and 5.6 aren't Covered Models either.

Claude Opus 5.6 requires 30-day data retention, with one exception: organizations that are eligible to use it with zero data retention (ZDR). On the Claude API, a request that doesn't meet this requirement returns a 400 error. Organizations on standard data retention have nothing to change, so the check matters for those with a ZDR arrangement.